Before starting work on a Zoom integration, a developer needs three things in place: OAuth credentials (a Client ID and Secret), an app that has been created in the Zoom App Marketplace (marketplace.zoom.us), and a Zoom account at the Pro, Business or Enterprise level. This list of prerequisites comes from `zoom-general`, the shared platform guidance skill of the partner-built Zoom plugin in the anthropics/knowledge-work-plugins repository on GitHub.